**Q: When Claude Code says I'm being limited, how can I tell whether it's my plan or the servers? The errors used to look alike to me.**

Claude Code 2.1.108 (April 14, 2026) improved its error messages on exactly this point: server rate limits were distinguished from plan usage limits, so the message indicated which of the two you had hit.

Two other error improvements shipped in that release. For 5xx and 529 errors, the message showed a link to status.claude.com, where you can check the service's status. And when you entered an unknown slash command, such as a mistyped name, Claude Code suggested the closest matching command.